A dashboard built on Claude Platform's Rate Limits API will have nothing to show for token counting, file or skill limits. Limits for the Token Counting API, the Files API, and the Skills API are left out by both the organization and the workspace list endpoints. Asking for them explicitly is allowed and simply produces a `data` list with no entries. The filter values that trigger this result are `group_type` set to `token_count`, `files`, or `skills`.